**Q: "Living code" in insurance regulation: what does DXC's Bill Pieroni mean by it?**

Bill Pieroni, DXC Technology's Global AI, Strategy & Growth Executive, uses the phrase for a future in which regulation itself becomes "living code" that updates itself as the rules change. In his vision, the friction of regulatory change is removed where it originates. The idea appears in Anthropic's customer story about DXC and Claude, which notes that embedding a new rule has historically taken the insurance industry 12 to 18 months and that DXC now does such work in days. Self-updating regulation is presented as Pieroni's vision, not as something already in place.